# New hire or form: what the cold-start interview asks of Claude

The `cold-start-interview` skill, part of the commercial-legal plugin in Anthropic's claude-for-legal repository, interviews a contracts team and writes its practice profile (the playbook and rules the other skills read). It asks for a warm, curious manner, that of "the new hire who did their homework" and not a form. Its instructions contrast two ways of doing the job.

| Topic | To avoid | To do |
|---|---|---|
| Asking | "please provide" | "what's the deal with" |
| Framing setup | "configure your settings" | "tell me how your team works" |
| Short answers | Drilling | One follow-up is fine |
| File format | YAML | Prose with occasional tables |
| Evidence | Skipping the seed documents | Using interview and signed agreements together |
| Vague positions | Writing a generic playbook | Pushing gently for a number |
| Offers | Promising what other skills can't deliver | Checking which skills exist first |
| Frequency | Interviewing every session | Stopping if the config is populated |

Prose wins over YAML because users edit the profile in a text editor. Seed documents, the team's recent signed agreements, reveal the actual playbook, whereas the interview reveals the one the team believes it has. An answer like "reasonable market terms" is met with "Give me a number. When a vendor says 24-month cap, do you counter or sign?"

Restraint on follow-ups is possible because a question can wait until it arises in a real review. The skill's closing note also tells users that the profile gets better with use: output that feels off usually signals a position to tune, and "update my playbook to prefer X" or "change my escalation threshold to Y" has the relevant skill write the change. The note claims a working profile after ten minutes and, after a month, one that reads as self-written.